**Which mismatch classes end up where in daily-production-report?**

This skill in Anthropic's Claude for Manufacturing plugin routes records by their `data-consolidate` mismatch class number before numbering any row. It decides from the record's own type and dates, never by recognising a part number.

- Classes 1, 2, 3, 4, 5 and 8 are exceptions or problems.
- Class 7, a date-window gap, is a coverage statement in the freshness banner.
- Class 6, a one-sided record, goes under "Checked, nothing wrong" unless it carries `contradicted_by`.

A contradicted record is an exception. The skill's example is WO-88412, closed with no output while NCR-2026-0141 found bad parts from it, which is labelled *"one-sided, contradicted by NCR-2026-0141"*.